Page 1 of the S&P Global earnings-preview-beta report template (anthropics/financial-services) contains the executive thesis, written as 2-3 short paragraphs plus bullet points. There are six bullets. EPS and Revenue each set the report's own estimate against consensus. Guidance covers what to expect on forward guidance. Key metric names the most important sub-headline metric to watch. Stock catalyst says what would move the stock up or down post-print, meaning after results are released. Key debate states what bulls and bears disagree on.